The `backend` parameter decides where a Managed Agents memory store keeps its memories when the store is created through the Claude API beta on Amazon Bedrock. It is optional: leaving it out or sending null has the same meaning as `{"type": "managed"}`. Once the store exists, its backend can't be changed.

```json
{
  "name": "User Preferences",
  "backend": {
    "type": "managed"
  }
}
```